Working with individual files, copying and pasting easily, and Claude's responsiveness are the qualities that make Claude's native interface the go-to tool for one engineer who also has AI-integrated code editors available. "I find it so much easier and faster to use through the Claude UX than through a code editor," she said, with UX meaning user experience. The engineer is Nicole Hedley, co-founder of Headstart, who states her preference for Anthropic's UX in Anthropic's customer case study on her company.